**Timeline: Claude at Pacific Community Ventures**

These points follow the Claude customer case study on Pacific Community Ventures (PCV), a community lender, which gives most of its dates in relative terms.

- **More than three years before the case study:** PCV built AIKKA, its smartphone voice survey tool.
- **While building AIKKA:** The team fed the same voice transcripts to several AI providers and watched how each categorized, or “coded,” the responses. “When we compared across providers for the level of nuance and the accuracy of the coding, Claude always won out,” said Chief Data Officer Sachi Shenoy. By the case study's account, other providers called a mostly positive answer positive, whereas Claude kept the contradictions.
- **After the comparison:** PCV moved to Claude exclusively and ran AIKKA on Claude Opus through the API. The surveys belong to its national Good Jobs Community of Practice program among small business owners and their workers.
- **Two years before the latest survey:** The team ran a 12-person focus group over several weeks.
- **Over the year before the case study:** Confidence in Claude's tagging grew enough that data scientists moved to spot checks, freeing time for analysis.
- **Most recent survey:** A nationwide voice survey for a research paper on job quality reached close to 300 small business workers. Shenoy said it surfaced the focus group's depth in much less time. Across its qualitative research, the team was working at 10x or more its earlier scale.
- **Planned next:** PCV's second Claude build, an underwriting co-pilot, was to get two months of testing, with rollout targeted for late September if all went well. Shenoy said it augments underwriters' decisions and “never replaces the human.”